**Q: I'm new to this. My chat app runs on Claude, and users will ask things like "What open pull requests are there across all my repositories?" What has to be in place for that to work?**

To answer that question, Claude needs tools that access GitHub's API. You could build those tools from scratch, but Model Context Protocol (MCP) gives you a shorter route. With MCP, your application connects to an MCP Server for GitHub, a dedicated server that wraps a large amount of GitHub functionality and exposes it as a standardized set of tools. Your chat app uses that connection to make GitHub tools available to Claude, and you avoid implementing each one yourself.